Both ends of a secret swap need care. At the start, the new secret becomes subject to the hosts and settings already stored on the credential, any token endpoint among them, and someone else may have edited those. At the end, the old secret should stay valid at the service for a few minutes after the change. So read and verify first, update second, and revoke last. That is the order for rotating a Claude Tag Bundle credential with the Claude Tag API, which is in beta and limited to Claude Enterprise organizations.